**Sticky routing: what it saves and when it applies**

Sticky routing belongs to server-side fallback, the Claude API beta that retries refused requests on another model. Once a fallback model has answered, later requests in that conversation go straight to it. The requested model doesn't run and isn't billed, and only the fallback model's rate limits are touched. To qualify, a request sets `fallbacks`, names the same model, and starts with the same `system`, `tools` and messages. Routing is best effort, so the requested model can still run again.